**Q: Which other Zoom plugin skills does the Virtual Agent one link out to, and for what?**

Four skills are listed under chaining in `build-zoom-virtual-agent`, the Zoom Virtual Agent reference skill of the partner-built Zoom plugin for Claude in the GitHub repository anthropics/knowledge-work-plugins. Chaining means using another of the plugin's skills alongside this one. The contact-center skill covers Contact Center app, web and mobile patterns. The oauth skill handles OAuth app setup and tokens. For API workflows that automate a knowledge base, the link goes to rest-api. Event-driven backend follow-up goes to webhooks. Each link points to a sibling skill file, such as `../webhooks/SKILL.md`.